**Q: I've got a spare Linux VM and an MCP server on the same private network. Enough to host an MCP tunnel, or am I missing something?**

A VM is a valid target once it has Docker and Docker Compose. MCP tunnels on Claude Platform (research preview) deploy their stack, cloudflared plus Anthropic's proxy, either that way or on a Kubernetes cluster. Your one Model Context Protocol server meets the minimum, which is at least one running in your private network. You also need the tunnel itself: create it in the Claude Console or through the API. The third route is the Helm chart's setup hook, which can create a tunnel during install. Tunnels API authentication and outbound connectivity are prerequisites too.